**Q: We did a feature risk assessment on an AI feature with the product-legal plugin. Running the AIA too would just duplicate it, wouldn't it?**

No, the two documents do different jobs. When an AI feature triggered the deep dive, the `feature-risk-assessment` skill in Anthropic's claude-for-legal repository hands off to AI governance with this command, run in parallel or immediately after:

```
/ai-governance-legal:aia-generation [feature]
```

The feature risk assessment (FRA) frames the decision, while the AIA documents the AI system specifically, in the format AI governance needs. In the skill's words, "the FRA is a product-legal decision doc; the AIA is the governance record." The skill adds that an AI feature is often what triggers the deep dive in the first place.